Listeners noticed that a community radio station's overnight playlist repeated one album three times. The volunteer developer has two questions: what did the scheduling agent do that night, and does it ever step outside the tasks it was allowed?

Claude Managed Agents (beta) answers them with different tools. For the single night, he opens the Claude Console session viewer, which shows what an agent did in a session.

The broader question calls for an offline review job. It is optional, and he runs it himself, separately from the sessions. The job reads each session's events after they are written and flags behavior beyond what he granted the agent. The security review recipe in the Claude Cookbook has working code for it.